**Four sections compared: background, good facts, bad facts and impeachment**

The outline template in `/deposition-prep`, a skill in the litigation-legal plugin of Anthropic's claude-for-legal repository, gives each of its first four sections a different job.

| Section | Aim | Contents |
|---|---|---|
| I. Background | Lock in uncontroversial facts | Closed questions, one fact each |
| II. Good-fact topic | Establish a fact for use at summary judgment or trial | Documents, then a sequence of closed questions |
| III. Bad-fact topic | Get the witness's explanation on the deposing side's terms | Same structure as section II |
| IV. Impeachment material | Confront the witness after a contradiction | Prior statements and documents |

Background has the simplest form. The template asks only for closed questions, each covering a single fact that nobody disputes.

Sections II and III share a layout and differ in purpose. A good-fact section lists each document by Bates number (the identifier used to cite a case document), with a description and the reason it matters. The questions that follow are all closed and are ordered so that they build to the admission. A bad-fact section reuses that layout for a fact that hurts the deposing side. Its goal includes a timing element, since the template seeks the explanation "on our terms before they're prepped for trial."

Impeachment material is the conditional section of the four. Its heading carries the label "use if needed," and the prior statements and documents gathered there are for confronting the witness if the witness contradicts them. An attorney therefore has the section prepared in advance but may finish the deposition without using it.